**One timeout for every call from a Java client**

When all Claude API calls in a Java application should share the same time limit, setting it once avoids repeating it on each request. The Anthropic Java SDK supports this at the client level, with the limit expressed as a `java.time.Duration` while the client is built:

```java
AnthropicClient client = AnthropicOkHttpClient.builder().fromEnv().timeout(Duration.ofSeconds(30)).build();
```

The 30-second value becomes the default for all method calls because it was given to the builder's `timeout` method.